Because the proxy in a Claude Enterprise MCP tunnel doesn't authenticate its caller, network access to it and to the MCP servers behind it must be restricted. Every MCP server also has to demand OAuth sign-in and expose no tools beyond those its purpose needs. Anthropic handles none of these three controls. They fall to the organization, which also answers for all content and traffic crossing its tunnel under the shared responsibility model.